**Q: Upgraded from Claude Max to Team this morning. No refund on my statement yet. Normal?**

Yes. After an upgrade from Claude Pro, Max, or Ultra to a Team plan, the prorated refund for the unused portion of your individual plan is issued roughly 24 hours after the Team payment goes through. Depending on your bank, several more business days can pass before it shows on your statement. If the individual plan was a Google Play purchase, that wait doesn't apply, although the refund can still take a few days to appear. No manual request is needed in either case.